Franchise owners of a laundromat chain complain that the operations assistant sounds like pasted fragments: "Clean lint traps daily. Refunds go through the kiosk." The developer prints only the parts of the reply that come with a reference and discards the rest.

When `claude-opus-5-6` cites `search_result` blocks (the application's own content, sent to the Claude Messages API with citations enabled), the assistant `content` holds a series of text blocks. Some have no `citations` field and carry lead-ins such as "Here's what I found about Acme Dashboard:". Others have a `citations` array of `search_result_location` objects. The complete answer is all the text blocks read in order. This Python loop works on the JSON form of the reply:

```python
answer = ""
for block in reply["content"]:
    if block["type"] == "text":
        answer += block["text"]
        for citation in block.get("citations") or []:
            answer += f" [{citation['source']}]"
```

Uncited blocks supply the connecting words, and cited ones gain a source marker.